A book translation service routes some jobs to a recent Claude model and others to an older one. The developer wants both routes to report when a long chapter plus its translation fills all the room the model has, so that partial output can be flagged.

The Claude Messages API signals this with the stop reason `model_context_window_exceeded`, which means Claude stopped at the model's context window limit. Availability depends on the model version. On Claude 4.5 and later models, the API can return the value with no beta header. On earlier models, the request has to include the beta header `model-context-window-exceeded-2025-08-26` to enable it.

The service therefore adds that header to requests bound for models older than Claude 4.5 and leaves the newer route unchanged. One check of `stop_reason` then covers both routes, and matching responses are treated as truncated.